**Markdown review file for Claude eval inputs**

The markdown review file is the default way to present a Claude app eval's inputs for approval. It opens with a table listing `id`, `tags`, `expected` and the path of any attached file. After the table comes one section per case, with the input text in a fenced block. If the reviewer already uses a viewer, notebook or markdown convention for prompts and transcripts, that is preferred, because the aim is for the inputs to be read.